**The /setup command in the PayPal plugin for Claude**

`/setup` is the slash command that configures the PayPal plugin for Claude. It does three things: it verifies credentials, tests the connection to the MCP (Model Context Protocol) server and shows the active environment.

```
/setup
```

The plugin it configures is a PayPal development plugin listed in the Claude plugin marketplace, used to integrate payments, subscriptions, invoices, disputes and more.